Asked to prepare a job, Claude tries to book a crew and order panels in the same response. A solar installer's developer wants the booking to proceed and the order to stop, so he drafts a reply listing a separate decision per action.

Inference hooks doesn't work that way. In this feature, available only to Claude Enterprise organizations, Anthropic sends the company's AI security server one tool call frame listing the tool calls Claude produced, and a single verdict covers the whole frame. Allowing some calls while denying others isn't possible. His Python has to collapse the checks into one answer, using his own `is_forbidden` function:

```python
calls = [b for b in frame["messages"][-1]["content"] if b["type"] == "tool_use"]
deny_frame = any(is_forbidden(call) for call in calls)
```

Code that Claude runs in the code execution tool can also make tool calls. Those reach the server in separate tool call frames before they run.